**How much power does the gateway client certificate carry in the openshell-policy reference, and where does it live?**

A lot: it can approve rules, create sandboxes and read sandbox logs on the OpenShell gateway. In this anthropics/claude-quickstarts design, the reviewer service, the audit collector and the dispatcher (through the `openshell` CLI) hold it, and it never reaches a workload container, where the agent runs. `make pki` writes it under `state/openshell/pki`, readable by its owner only. Whoever holds it has the last word on a sandbox's policy until that session's next `verify-sandbox`, the check that proves the policy the gateway reports for the sandbox.